Preserved thinking, which decides what earlier thinking blocks a supported Claude model can use, keeps reasoning valid across a model switch. The Claude API never alters your messages, and dropping a block that the new model can't read isn't treated as a change to the conversation. Blocks from the old model and the new one therefore both remain valid. Permanent loss in a switch happens only when your own code removes the thinking.